**What happens if I hit Disconnect on the Claude app's Home tab in Slack? Do my old DMs with Claude disappear?**

They don't. Selecting **Disconnect** in the Claude app's **Home** tab removes the link between your Slack and Claude accounts and revokes the tokens Claude Tag held for you. Your earlier direct-message conversations, the notes Claude kept for them, and any channel work you started are not deleted. That data goes with the workspace, for example when an Owner disconnects the workspace from Claude Tag.

Claude keeps responding in channels afterward. One-to-one direct messages and your personal connectors stop working for you until you reconnect.